The "Usage & cost Admin API cookbook" is an August 2025 recipe from Anthropic in the Claude Cookbook (platform.claude.com/cookbook), listed under the Observability tag. It shows how to work with Claude API usage data and cost data in code: first accessing that data programmatically through the Admin API, and then analyzing it.